Before writing code for a tool that condenses contracts or case law, a team has three questions to settle. Does the work call for a large language model such as Claude at all? Which pieces of information must appear in the output? By what standards will the output be judged? Answering them in turn completes the three planning steps for legal summarization with Claude: deciding on fit, determining the details to extract, and establishing success criteria.